**EFS onboarding on Bedrock: frequency, precondition and special cases**

EFS onboarding is the set of steps by which a platform, a company serving Claude through Amazon Bedrock, sets up Enterprise Frontier Safeguards for one of its end customers. It is repeated for each end customer who uses EFS. It starts only after that customer's S3 bucket and KMS key have been chosen or set up. Anthropic has separate guidance to read beforehand for three kinds of end customer: one who already has a user profile, one who buys API access from the platform, and one who serves Claude to their own customers.